# Troubleshooting sign-in on a split domain in Claude

These entries apply to split domains, where one verified domain uses several identity providers (SSO applications). The feature is in beta for parent organizations enrolled in centralized management, on Enterprise plans and Claude Platform.

**"Access managed by your organization" appears after signing in.**
The identity provider is set to "Only people in its SCIM directory", and the directory doesn't list this person. Unlisted people don't see that identity provider after typing their email address, but two routes still reach it: its tile in the identity provider's app dashboard and Claude Desktop's one-click sign-in. Both routes end in refusal once the person has signed in.

**Claude Desktop sent an unlisted user to the identity provider.**
This is expected. One-click sign-in is configured with the `loginSsoOrgDomain` device management (MDM) setting, and it doesn't check the directory. Contact your account team to ask for a setting that names one identity provider.

**The person is in the directory but isn't recognized.**
Compare addresses. The email address in Claude must be the one the directory lists. Uppercase and lowercase differences are harmless, but a second alias for the same mailbox isn't accepted: j.doe@ doesn't match jane.doe@.

**No identity provider is offered, and email or Google sign-in doesn't work either.**
The domain requires SSO, so someone who is offered no identity provider on the sign-in page has no other way in from there. If the person should have access, add them to the identity provider's SCIM directory, or change the setting back to "Everyone at its domains". Also check whether every identity provider on the domain is hidden. That configuration is appropriate only when everyone signs in from the app dashboard.